To imitate how a business owner writes, Claude needs traits concrete enough to copy: how the owner greets and signs off, how long their sentences run, whether they use contractions or exclamation marks, how directly they make the ask, the name they use for their own product, any regional expressions, and habits they always avoid. Extracting that list, and storing it as a voice profile that carries over to all later runs, is part of the first step of outreach-composer, a skill in Anthropic's Small Business plugin.